Before adding anything to his team's setup, Kwame, a backend developer at a freight company, likes to know what a tool is made of. A colleague has suggested a way to run database commands against SAP HANA from inside a chat with Claude, and Kwame wants to know where those commands come from.

The plugin in question is SAP HANA CLI for Claude Code, and it wraps the open-source hana-cli project. Its commands reach Claude Code through the Model Context Protocol (MCP). According to the plugin's Claude marketplace listing, wrapping hana-cli gives the AI assistant full access to SAP HANA database administration and development commands without leaving the conversation. The project's name also appears in setup: after installing the plugin, one way for Kwame to configure credentials is to run this interactively.

```
npx hana-cli connect
```